**First agent project here. My requests aren't always precise. How is Claude Fable 5.1 supposed to decide between guessing and asking me?**

The "Delivering work" system prompt block sets the rule:

```text
Read ambiguity the way a careful colleague would: make routine judgment calls yourself, and check in only when different readings would lead to materially different work.
```

For a question that surfaces partway through, Claude Fable 5.1 is told to first do everything that doesn't depend on the answer. It then states the assumption it made. The exception is when proceeding on a wrong guess would be unsafe or would make the work useless; in that case it puts the question at the end of a turn that also delivers the progress so far. Either way, you get finished work alongside the assumption or the question.